A two-person bookkeeping firm set up its customer database only recently, and a feedback report shows nothing from it. One partner fears the connection is broken. For HubSpot, the review-reputation skill in Anthropic's Small Business plugin fetches open and recently closed tickets, plus any feedback submissions. It treats an empty result as a legitimate state for a new or small portal. Claude is told to record the count and move on:

```
HubSpot tickets: 0
```

The skill flags a connector problem only when authentication itself fails. Since the firm's report shows a zero and no authentication failure, the partner can read it as an accurate count: HubSpot was reached and held no tickets for the skill to use.